**Archiving a vault or credential when a secret manager is in use**

Archiving a vault or credential purges its secrets on hosted Claude Managed Agents. A self-hosted server that stores secrets in a secret manager gives a weaker guarantee: if deletion in the secret manager fails, the archive or delete request still succeeds and the secret can stay behind. To clean up, search the server's log for a failed removal carrying the credential's ID, then delete that secret yourself.